**I expected auto-review to check my Claude Science results in Cowork, but it never kicks in. Is something broken?**

Nothing is broken: auto-review doesn't run in Cowork. You can still run the Reviewer, the Claude Science feature that has Claude check its work, by starting it yourself. Make sure the Claude desktop app is at version 19.56994.0 or later, which is higher than the 19.28495.1 minimum for using Claude Science in Cowork at all. Start a new Cowork task, and once Claude has used Claude Science in it, open the task's side panel and choose **Review**. Interactive viewers, which let you explore cell types, gene expression, and proteins, do work in Cowork. Claude Science is in beta.